# Questions and answers: from `fields.json` to a filled PDF in the research-agent PDF skill

The research-agent demo in the anthropics/claude-agent-sdk-demos repository has a PDF skill whose FORMS.md covers forms that lack fillable fields. Such forms are completed with text annotations, driven by a file named `fields.json`.

**How is `fields.json` organized at the top level?**
It has a `pages` list and a `form_fields` list. Each item in `pages` gives a `page_number` along with `image_width` and `image_height`, the size of that page's image in pixels. Each item in `form_fields` describes one field on the form.

**Which value ends up on the page?**
The `text` value inside a field's `entry_text` object. It is added as an annotation at the location of `entry_bounding_box`, the rectangle marking where data should be entered.

**What happens if no font settings are given?**
Both are optional. An omitted `font_size` defaults to 14, and an omitted `font_color` defaults to 000000 (black). A color is written in RRGGBB format.

**How is a checkbox checked?**
Its `entry_text` is set to the letter X:

```
"entry_text": {
  "text": "X"
}
```

The `entry_bounding_box` must target the small checkbox square rather than the words next to it. Those words, such as "Yes", belong in `label_bounding_box`.

**Which command writes the finished document?**
Step 4, the last step of the workflow, runs this script from the directory that holds FORMS.md:

```
python scripts/fill_pdf_form_with_annotations.py <input_pdf_path> <path_to_fields.json> <output_pdf_path>
```

It takes the input PDF, the path to `fields.json` and an output path, and it creates the filled-out PDF by adding annotations based on the information in that file.